**Which permission does a telemetry destination call need on Claude Platform on AWS?**

To add a destination with `POST /v1/organizations/telemetry_destinations`, a principal on Claude Platform on AWS needs `CreateAccountTelemetryDestination`; a `GET` on that path needs `ListAccountTelemetryDestinations`. Calls on one destination at `/{id}` depend on the method: reading with `GET` requires `GetAccountTelemetryDestination`, changing with `POST` requires `UpdateAccountTelemetryDestination`, and removing with `DELETE` requires `DeleteAccountTelemetryDestination`. Running a test through `POST /{id}/test` is covered by `TestAccountTelemetryDestination`. Viewing a destination's workspaces through `GET /{id}/workspaces` falls under `ListAccountTelemetryDestinationWorkspaces`. All of these AWS IAM actions carry the service prefix `aws-external-anthropic`.